**`disableNonessentialTelemetry` depends on third-party mode**

`disableNonessentialTelemetry`, the Claude Desktop managed-configuration key that blocks product-usage analytics, applies only while the app runs in third-party mode. A user who chooses Claude.ai at sign-in can leave that mode, and the key then does not apply. Administrators who want to prevent users from leaving third-party mode this way use the `deploymentMode` key.